A Claude Code user can have the auto-mode classifier look at every shell command, Bash or PowerShell, instead of just those that match arbitrary-code-execution patterns. When auto mode denies something, release 2.1.193 made the reason visible in the transcript, in the toast announcing the denial, and under recent denials in `/permissions`. The wider classifier coverage arrived in that same release as the setting `autoMode.classifyAllShell`.